Real-estate listing drafts pile up at a property agency, which sends the follow-up turns to `claude-haiku-5-5` as one bulk job. The developer wants to choose what happens when a saved conversation was edited, and first tried placing the option at the top of the job, next to the list of items.

In the Message Batches API on Claude Platform, that choice belongs to each item. The `block_binding` object goes inside the item's `params.thinking`, giving the full path `params.thinking.block_binding.prefix_mismatch_behavior`:

```json
{
  "params": {
    "thinking": {
      "type": "adaptive",
      "block_binding": {
        "prefix_mismatch_behavior": "drop_block"
      }
    }
  }
}
```

The value governs thinking blocks that fail the prefix check, meaning content before them changed after Claude wrote them. `"drop_block"` removes them, while `"error"` makes the item resolve as `errored`. The setting goes with the beta header `anthropic-beta: thinking-binding-controls-2026-08-01`.